# Worked example: turns that Claude Code starts with its own prompt

An application on TypeScript Agent SDK v0.3.269 gives each regular message (one without `isSynthetic: true`) a `uuid`, and reads `user_message_uuid` to learn which message a turn is answering. Call two such messages A and B.

**Case 1: a restart interrupts a turn.** A opened the turn. Under `CLAUDE_CODE_RESUME_INTERRUPTED_TURN`, Claude Code generates a prompt to continue it.

- A was the interrupted turn's last prompt, so the continued turn answers A at first and echoes its `uuid`, which needs v0.3.268 or later. The same would hold had A been picked up during the turn.
- Both attempts refer to A, so the application reads `resume_reason`, a short token such as `interrupted_turn`, to recognize the continued turn's frames.
- Had the last prompt not been a regular message from the application, the continuation would begin by answering none of its messages.
- The user sends B, and Claude Code picks it up between tool calls. The turn answers B from there.

**Case 2: some other self-generated prompt.** The early frames have no `user_message_uuid`, since the turn answers nothing the application sent. Once B is picked up between tool calls, the turn answers and echoes B. Before v0.3.265 these turns echoed nothing.

**What the pickup looks like.** In both cases the first reply after the change carries B's `uuid`, on v0.3.265 or later; older versions set the field on a single reply frame per turn. B's `uuid` also joins the result's `user_message_uuids`. That list (v0.3.259 or later) names every message of the application's that the turn answered, up to 64, always includes `user_message_uuid`, and is set on the result and on reply frames that carry the single field.